**Showing estimated cost in Claude Desktop on 3P**

When an organization wants Claude Desktop on 3P, the third-party deployment of the app, to show estimated cost, the setting to use is `inferenceModelPricingEnabled`. Two related Connection settings go with it: the price multiplier is configured through `inferenceModelPricingMultiplier`, and model pricing is configured through `inferenceModelPricing`. An Admin Console deployment can use all three of these keys too.